The Cortellis CMC Intelligence connector for Claude is designed for life sciences and regulatory teams. It connects Claude to Clarivate's regulatory content on chemistry, manufacturing and controls (CMC). Its Claude marketplace listing says the connector delivers "fast, transparent, and compliant insights," and that these help users accelerate research, reduce manual effort and make better-informed decisions.